**Isn't reporting a tool error to Claude a dead end? I assume the task is over at that point.**

It isn't. With the Claude API, a `tool_result` block (your reply to a tool call) that has `is_error: true` is input that the model reads. A model such as `claude-opus-5-6` receives both the flag and the error text, and several paths are open to it. It can call the tool again with corrected input, for example after a malformed date. It can turn to the user and ask for clarification. It can also explain the limitation that it ran into, such as a cap on attendees per calendar event. The error text is what the model works from, so send the actual message back.